A freelance web developer gets three cut-off answers from Claude Code in one week and wants to know whether to blame the service, the café Wi-Fi or her laptop. Each ends with `The response above may be incomplete.`, Claude Code's notice for a streaming response that failed partway. The first sentence tells them apart:

* `Server error mid-response`: an overloaded or 5xx server error hit mid-stream. This variant needs v2.1.199 or later; earlier versions discarded the partial output and reported the whole turn as an error.
* `Connection lost mid-response`: the connection dropped, or a proxy or gateway ended the response body cleanly before the response had finished.
* `Your computer went to sleep mid-response`: the machine slept during streaming, and on wake Claude Code treats the connection as broken and stops reading from it.

In an interactive session, she replies `continue`.